`screenshot` is the member tool of the computer use toolset (`computer_toolset_20260801`) on the Claude API that returns an image of the desktop. It has a usual place in a batch action, which is a response holding several member `tool_use` blocks that the application runs in order. A model using the toolset, such as Claude Opus 5.6, typically puts `screenshot` last in the batch. The image lets it observe what the earlier actions produced before it determines its next step.